**My Agent SDK app has a `canUseTool` callback, and unattended runs just sit there waiting on it. When does `--permission-prompts none` actually make a difference?**

Your setup is the situation where it matters most. Claude Code calls the thing that answers permission requests a permission host, and there are two kinds: an Agent SDK app with a `canUseTool` callback, or an MCP tool passed with `--permission-prompt-tool`.

If a run has such a host and you've supplied neither the `--permission-prompts none` flag nor the `permissions.denyInsteadOfPrompting` setting, the run waits for the host to respond to each permission request. That explains the waiting you see. With `--permission-prompts none`, Claude Code settles those requests without consulting the host, denying calls that still need approval unless a `PermissionRequest` hook allows them.